**Same cloud, different MCP support**

Two platforms on AWS serve Claude, and they differ on MCP. Claude Platform on AWS offers the connector in beta, while Amazon Bedrock has no support for it. Outside AWS, Microsoft Foundry and the Claude API have the beta and Vertex AI does not. The feature is the MCP connector, and it is not generally available on any of these five platforms.